**Q: Millions of ads at once at Advolve? How, and was Claude hard to integrate?**

Advolve co-founder João Sobreira credited Claude's speed. In Anthropic's case study on the digital marketing company he said, "Since Claude powers our platform's central reasoning, we can efficiently manage millions of advertisements simultaneously due to its processing speed." The case study does not specify which Claude model version Advolve used. On integration, Sobreira reported little difficulty. He called it straightforward and said that this let Advolve's team focus immediately on building its specialized workflows and features.